**First time doing this. I've been asked to attach our bucket to Enterprise Frontier Safeguards on Claude Platform. What's the overall flow, and is it UI only?**

Start in your own cloud account, where you create the bucket (Amazon S3 or Google Cloud Storage), its key, and its roles. Then connect them in the Claude Console. That is the setup for customer-owned storage in Enterprise Frontier Safeguards (EFS), which is in beta, on Claude Platform.

The Console isn't the only route. You can also use the Admin API to register, activate, and attach your bucket. One step stays in the Console on that route: you still get the setup file from the Claude Console, so the Admin API alone doesn't cover the whole process.